What happens if a team does nothing, what changes if it hires and what frees up if it deprioritizes work are the three scenarios compared at the end of a capacity plan in Anthropic's Operations plugin. Before them come recommendations drawn from four options:

```markdown
### Recommendations
1. [Hire / Contract / Reprioritize / Delay]
2. [Specific action]
```

Both parts are set out in the output template of the `/capacity-plan` skill.